Content Quality Rule 14 in the S&P Global tear-sheet skill (anthropics/financial-services) covers pending divestitures. If a company has announced a pending divestiture of a segment or business unit, Claude is to add a footnote or parenthetical to the segment table, as in the skill's example "Mobility* — *Pending divestiture, expected mid-2026". Corp Dev and IB/M&A tear sheets also get a one-line note below the table showing pro-forma revenue and revenue mix excluding the divested segment, which helps readers evaluate the "go-forward" business without doing the math themselves.